An envelope wraps every Claude Managed Agents webhook event in two layers of JSON. The outer layer carries `"type": "event"`, the event's `id` and `created_at`. The inner layer, under the key `data`, carries the event kind plus the IDs of the resource, the organization and the workspace. A session that went idle produces this shape, in which `data.id` is deprecated in favor of `data.session_id`:

```json
{
  "type": "event",
  "id": "whe_9d5c1f7e...",
  "created_at": "2026-03-18T14:05:22Z",
  "data": {
    "type": "session.status_idled",
    "id": "session_01XYZ...",
    "session_id": "session_01XYZ...",
    "organization_id": "8a3d2f1e-...",
    "workspace_id": "c7b0e4d9-..."
  }
}
```